**Q: Defaults are usually safe, so I never touched the timeout setting when I turned on Resumable Messages. We're on Claude Models on Google Cloud (Anthropic managed). Anything to worry about?**

Yes, this default is a trap on that platform. The server timeout, which limits how long the API works on a single request, is 60 minutes unless you change it. On the Anthropic-managed Google Cloud offering, a long request can end at 30 minutes, so the timeout is never reached and the turn doesn't pause on it. A request that ends this way comes back without a resumption token, the value a follow-up request needs to continue the turn.

Resumable Messages is in beta. Keep sending the `resumption-2026-10-08` header and set the top-level `server_timeout_minutes` field to an integer from 15 to 29.